**`not_found_error` and model naming on the Anthropic-managed Google Cloud offering**

`not_found_error`, delivered with HTTP status 404, is what Claude Models on Google Cloud (Anthropic managed) returns when a request asks for a model that your Anthropic organization has no access to. Model naming needs no translation, since the offering uses the Claude API's model IDs, such as `claude-sonnet-5-6`. Its model lifecycle, including deprecation dates, also follows the Claude API's schedule.